**Agent Proxy and Claude Tag AWS role connections**

Agent Proxy is the component that signs Claude's AWS requests when a Claude Tag AWS role connection is in use. It applies the IAM role's temporary credentials to each request at the network boundary, which keeps those credentials out of Claude's sandbox. Claude makes the calls with `curl`, an AWS SDK, or the AWS CLI, just as it does with an AWS SigV4 credential, the stored-key alternative. Not every tool is compatible: Docker with Amazon ECR is one that doesn't work through the connection.